Before loading Claude project records into the company warehouse, a data engineer named Faisal has to design the table, and he would prefer not to guess the columns from one sample response.

Each project returned by the Compliance API's List projects endpoint, `GET /v1/compliance/apps/projects`, has these fields:

- `id` and `name`
- `created_at`, `updated_at` and `deleted_at`
- `href`, the URL to view the project in claude.ai, or null
- `is_coordinated` and `is_private`, both booleans
- `organization_uuid`, the organization the project belongs to
- `user`, the creator's information
- `organization_id`, a tagged organization ID

The last field, `organization_id`, is deprecated, so Faisal keys his organization column on `organization_uuid`. He makes the columns for `href`, `deleted_at` and `user` nullable, since each of them can be null.